A developer at a continuing-education company for accountants has been asked to stop setting up the monthly online seminars by hand and to have their booking system do it instead. She works with Claude and wants it to have the relevant Zoom endpoints close by.

The partner-built Zoom plugin in the anthropics/knowledge-work-plugins GitHub repository is meant for this kind of work: it helps plan, build and debug Zoom integrations. Its rest-api skill contains a REST API webinars reference, at `partner-built/zoom-plugin/skills/rest-api/references/webinars.md`, which covers the Zoom endpoints for creating and managing webinars programmatically. The file lists endpoints to create, get, update and delete a webinar, endpoints to list and add registrants, the webinar type values, and the required scopes. She installs the plugin directory as a local Claude plugin, and the webinars reference comes with it.